Can cloud access rules shut someone out of one particular workspace of Claude Files API uploads? The answer depends on the platform. A policy that denies or grants access to a named workspace is possible with IAM on Claude Platform on AWS. With Claude Models on Google Cloud (Anthropic managed), a role reaches all workspaces in the project at once, which means that dividing a single project into workspaces places no limit on who can read, use or manage the resources inside them.